`ANTHROPIC_API_KEY` and `GITHUB_TOKEN` are the two environment variables listed for the SAST Evaluation Tool in Anthropic's anthropics/claude-code-security-review repository, a tool that runs the Claude Code Security Reviewer on GitHub pull requests. They differ in status. `ANTHROPIC_API_KEY` is required, because it provides Claude API access. `GITHUB_TOKEN` is only recommended, and the stated reason is GitHub API rate limits.